**Can a customer with HIPAA requirements use linked billing?**

*One of our customers needs HIPAA coverage and wants to link its Claude Console organization to our app so that Anthropic bills it directly. Can we go ahead?*

Not during the beta. Customers with HIPAA, FERPA, or CMEK requirements can't use linked billing while it's in beta, and your platform shouldn't link a customer who needs any of those three kinds of coverage. The reason lies in where the work happens: linked requests run in your platform's organization, and only the billing goes to the customer. Whatever business associate agreement (BAA), encryption keys, or retention settings the customer has therefore don't apply to those requests.